An operations console at Hassan's company lets staff paste in the identifier of an agent's memory container, and people keep entering the display label or a truncated value by mistake. He wants to reject bad input before any request goes out.

Memory stores in the Managed Agents beta of the Claude API on Amazon Bedrock have a unique `id` with a fixed shape. It begins with `memstore_`, may continue with `local_`, and ends with 24 letters or digits:

```
^memstore_(local_)?[0-9A-Za-z]{24}$
```

A valid example is `memstore_01Wf3kQ8tZxB2mVr7HcJ4aNd`. Hassan validates the field against this pattern. The `id`, returned by `POST /anthropic/v1/memory_stores`, is the right value to collect because it is what attaches a store to a session, while store names don't have to be unique.